Where an organization stores its data can decide whether Bundle changes succeed in the Claude Tag API, a beta open only to Claude Enterprise organizations. With data stored outside the US, adding a repository or plugin fails every time, as does adding or updating a credential or domain entry, so further retries should stop. The failure shows up as a `503` that never clears. The Anthropic account team can confirm whether this is your case. If it isn't, and no GitHub organization in the Bundle blocks Claude's GitHub App, the next step is support.